**Tracing a sign-in, call by call, to an MCP server behind a Claude Enterprise tunnel**

Follow a member who signs in from Claude to an internal ticketing MCP server reached through an MCP tunnel. The server uses OAuth, and two different parties place the calls.

1. *Claude discovers the endpoints.* By default it reads two documents: `/.well-known/oauth-protected-resource` on the MCP server, and the metadata of the authorization server (the company's identity provider). A private authorization server usually lists internal hostnames, and sign-in fails at that point. It also fails with a public one whose source-IP allowlist omits Anthropic's outbound IP addresses.
2. *Claude registers a client*, if dynamic client registration is in use. The registration endpoint has to be public or on a tunnel hostname, and so does the metadata.
3. *The member's browser opens the authorization endpoint.* This URL must be public or on a corporate network that the device has joined. A tunnel hostname is ruled out, because only Claude can connect to one.
4. *Claude calls the token endpoint*, again at a public address or a tunnel hostname.

Steps 1, 2 and 4 explain why an identity provider visible only inside the company blocks sign-in, and why the remedy sends Claude's calls to it through the tunnel. A route named `auth` combines with the tunnel domain shown on the tunnel's page in claude.ai to give an address like `https://auth.abc123.tunnel.anthropic.com`, with no port and no connector of its own. That route opens every path on its internal host and port to Claude and to any process able to reach the proxy, so prefer a target that serves just the OAuth endpoints.

An authorization server that is public, publishes public endpoint URLs and has no allowlist blocking Anthropic passes all four steps without this setup.